A pause in a Claude API stream right after Claude sends a tool search pattern is expected, because the search is running during that gap. Once it finishes, a `content_block_start` event reports the matches, and Claude continues using the tools that were discovered. Each match is an entry in a `tool_references` array, for example:

```json
{"type": "tool_reference", "tool_name": "get_weather"}
```

That array sits in a `tool_search_tool_search_result` object, which is the `content` of the event's `tool_search_tool_result` block, the result block of the tool search tool.